**Q: I've seen plenty of customer talks that stop at a prototype. I'm guessing the Sentry webinar on MCP and Claude Code also only covers the early experiments, given the "0 to 1" in its title?**

It goes further than that. In "Building with MCP and Claude Code: Sentry's 0 to 1 Story," Sentry co-founder David Cramer follows the company's adoption of Model Context Protocol (MCP) and Claude Code from initial exploration through to production deployment. According to the webinar's description, his firsthand account takes in Sentry's decision-making process, its technical architecture choices and its strategies for team adoption. He also discusses the obstacles Sentry met during implementation, the solutions that worked, and the measurable impact on productivity and code quality.